**Getting validated data from an agent in Python**

Omar, a data analyst, tracks code-health numbers in a spreadsheet. His Python agent explores a repository well, but he retypes its findings by hand because they come back as paragraphs.

Structured outputs in the Claude Agent SDK give him data that matches a JSON Schema. He imports `query`, `ClaudeAgentOptions` and `ResultMessage` from `claude_agent_sdk` and passes `output_format`. He uses the data only when the message is a `ResultMessage`, `is_error` is false and `structured_output` is present.

```python
import asyncio
from claude_agent_sdk import query, ClaudeAgentOptions, ResultMessage

todo_schema = {
    "type": "object",
    "properties": {"total_count": {"type": "number"}},
    "required": ["total_count"],
}


async def main():
    try:
        async for message in query(
            prompt="Count the TODO comments in this codebase",
            options=ClaudeAgentOptions(
                output_format={"type": "json_schema", "schema": todo_schema}
            ),
        ):
            if (
                isinstance(message, ResultMessage)
                and not message.is_error
                and message.structured_output
            ):
                print(message.structured_output["total_count"])
    except Exception as error:
        print(f"Session ended with an error: {error}")


asyncio.run(main())
```

The `except` matters because a single-shot `query()` raises after yielding an error result.